# Three parties, three sets of controls in Linked billing

Linked billing is a beta feature of Claude Platform OAuth that lets a product's Claude API usage be charged to the customer's own Claude organization. Control over it is divided among the developer, the customer and Anthropic.

| Party | What it controls |
| --- | --- |
| Developer | Registers an OAuth app for the product, creates a user profile (a record standing for one customer), and picks the payer on every request |
| Customer | Approves the app once, and can unlink it later |
| Anthropic | Bills customer-paid requests to the customer's organization, at the customer's own rates |

**The developer's entry conditions.** Only an organization that pays Anthropic directly, with prepaid credits or invoiced billing, can offer the feature. The registered OAuth app is also required, because Linked billing runs on Claude Platform OAuth.

**The handoffs.** The developer moves first by creating the user profile. A person with the Admin or Billing role in the customer's Claude organization then clicks the "Link your Claude organization" button in the product and approves the app on Claude's approval page. Control returns to the developer, whose back end sends that customer's requests as the app's operator service account, a non-human account in the developer's organization.

**The exits.** Either side can end the link. On the developer's side, an Admin can unlink the customer in the Claude Console, or the back end can end the connection through the API. When the customer unlinks instead, Anthropic sends the developer no notice, so checking whether customers are still linked is the developer's job.

**The charging rules.** The Linked Billing Beta Terms at https://www.anthropic.com/legal/linked-billing-terms set out how customers are charged.